**Who asked for this tool call?**

A platform engineer, Helen, reviews her agent's logs and sees a burst of expense lookups. She cannot tell whether Claude requested each one itself or whether a script that Claude wrote issued them, so she has been guessing from timing.

The caller field answers this under programmatic tool calling (PTC), the Claude API feature that lets Claude's code invoke tools from the code execution environment. In the Claude Cookbook PTC tutorial of November 24, 2025 (`claude-sonnet-4-6`, Python SDK), the agent loop labeled all eight `get_expenses` calls as programmatic because `block.caller["type"]` was `code_execution_20250825`. The value `direct` would mean that the model called the tool itself.

Helen adds the same check for every `tool_use` block:

```python
caller_type = block.caller["type"]
if caller_type == "code_execution_20250825":
    print(f"[PTC] Tool called from code execution environment: {block.name}")
elif caller_type == "direct":
    print(f"[Direct] Tool called by model: {block.name}")
```